Two colleagues open the same Claude management address side by side and see different screens. One of them, a help desk technician, opens a ticket because he thinks that his page is broken.

Nothing is wrong: the Claude for Government portal has three views, and a person's role determines which are reachable.

- **Tenant** is for tenant administrators, who manage the agency's overall deployment.
- **Organization admin** is for organization owners and tenant administrators. An organization is a group of users who share seats and policies.
- **Account** is for everyone.

A person with access to more than one view switches between them with the link in the page footer. If the technician is neither an organization owner nor a tenant administrator, Account is the only view open to him. The portal is at the agency's Claude for Government address followed by `/gateway`.